Role data can be temporarily unavailable at the moment the Admin API reads a Claude Enterprise group. The response then says nothing reliable about which custom roles the group has, and the correct reaction is to fetch it again. A group that truly has no roles attached comes back with `[]`. The degraded case is signaled instead by `null` in `role_ids`.